**How do I make C# traces of Claude API calls include content?**

Ask for it on the client that makes the calls. While debugging a prompt, for instance, a developer may want the Anthropic C# SDK's OpenTelemetry traces to carry content. The request is expressed as a content mode in the `AnthropicClient` initializer: follow the path `OpenTelemetry`, then `Traces`, then `ContentMode`, and assign `OpenTelemetryContentMode.Content`.

```csharp
AnthropicClient client = new()
{
    OpenTelemetry = new()
    {
        Traces = new() { ContentMode = OpenTelemetryContentMode.Content },
    },
};
```